**Q: If Claude Opus 4.1 is retired, is it gone everywhere at once, Google Cloud and Bedrock included? What about 4.5?**

A: Those statuses are platform-specific. On the Claude API and the other Anthropic-operated platforms, Claude Opus 4.1 is retired and Claude Opus 4.5 is deprecated. The two models are at different stages there, so don't lump them together. Claude Models on Google Cloud (Google managed) and Amazon Bedrock set retirement schedules of their own, which means the status on Anthropic-operated platforms doesn't tell you where either model stands on those two. If you call Claude Opus 4.1 or Claude Opus 4.5 through Google-managed hosting or Amazon Bedrock, check that provider's schedule.